**Q: I came across something called "TeamCity CLI" in the Claude plugin marketplace. What kind of plugin is it?**

The TeamCity CLI plugin, listed in the Claude plugin marketplace on claude.com, is an agent skill. Its listing describes it as an "Agent skill for interacting with TeamCity CI/CD using the teamcity CLI." CI/CD stands for continuous integration and continuous delivery or deployment, and CLI stands for command-line interface. In practice, the system that the plugin targets is TeamCity, and the tool through which the interaction happens is the `teamcity` command-line program, which gives the plugin its name.